**Q: I'm new to this. Once I upload a floor plan in Claude for Manufacturing, what's the first thing I should look at in the reply?**

Look at the count. After reading the drawing, the `daily-production-report` skill has Claude state how many machines, unlabeled shapes and areas it found before saying anything else. The skill's example wording is: "I read 23 machines and 4 unlabeled shapes, in 5 areas." The count leads so that you can tell at a glance whether a machine was missed. If the number does not match what the plant expects, that mismatch is the first thing to check, ahead of the zone-by-zone tables of proposed asset matches that follow.